Owen is adding three buttons to an internal dashboard with a Go backend: view, edit and retire. Each acts on one rule in his Anthropic organization, and he has the rule's ID.

For a federation rule, the Anthropic Go SDK's beta service `client.Beta.Organization.Federation.Rules` has a method per button. `Get` sends GET and `Update` sends POST to /v1/organizations/federation_rules/{federation_rule_id}, while `Archive` sends POST to /v1/organizations/federation_rules/{federation_rule_id}/archive. Every one takes the `federationRuleID` and a params struct of its own. Because all three return `*anthropic.BetaFederationRule`, Owen can render the result with a single function. Assume `client` is the SDK client and `ctx` is a `context.Context`.

```go
var get anthropic.BetaOrganizationFederationRuleGetParams
rule, err := client.Beta.Organization.Federation.Rules.Get(ctx, federationRuleID, get)

var update anthropic.BetaOrganizationFederationRuleUpdateParams
rule, err = client.Beta.Organization.Federation.Rules.Update(ctx, federationRuleID, update)

var archive anthropic.BetaOrganizationFederationRuleArchiveParams
rule, err = client.Beta.Organization.Federation.Rules.Archive(ctx, federationRuleID, archive)
```